**I have a session that was created months ago but ran yesterday, after our upgrade. Are its workspace files safe when we go back to the old release of self-hosted Claude Managed Agents?**

That depends on how you go back. In a database restore, the sessions whose `/workspace` files are at risk are the ones created since the backup, so a session that predates the backup isn't in that group.

A redeploy of release 0.16.x or earlier is broader: every session that ran after the upgrade is at risk, no matter when it was created. Your months-old session falls into that set.

For any at-risk session with files worth keeping, save its `/workspace` as a `.tar` file, one archive per session.